After a weekend spent switching a museum audio-tour app from an earlier Claude version to Claude Sonnet 5.6, its only developer is left with one problem she cannot explain. Her current plan is to keep guessing at fixes until something works.

Claude Platform gives her a more direct route: a developer who encounters any issue while migrating to a newer Claude model can contact support. The offer covers any issue met during a migration, so her unexplained problem qualifies. It applies to a move to Claude Sonnet 5.6 just as it does to a move to Claude Opus 5.6, Claude Haiku 5.5, Claude Fable 5.2 or Claude Mythos 5.2.

She can also check the Claude Sonnet 5.6 migration guide, the API overview for detailed specifications, and the Claude Platform release notes for API updates. She stops guessing and contacts support with a description of the problem.